**I like being explicit, so I was about to hardcode `ANTHROPIC_GOOGLE_CLOUD_BASE_URL`. Do I lose anything?**

You give up automatic routing. Claude Models on Google Cloud (Anthropic managed) has two base URLs: one ending in `workspaces/{workspace}/invoke`, and one ending in `claudeOrganization/invoke` for organization-level, user profile, and `/v1/compliance/` routes. The latest version of the SDK client, which is in beta, looks at each request and chooses between the two, but only when you haven't set a base URL yourself.

Leave the variable unset and the base URL is derived from your project, location, and workspace ID. If you do want to override it, the options are the `ANTHROPIC_GOOGLE_CLOUD_BASE_URL` environment variable or, for the `ant` CLI, the `--google-cloud-base-url` flag. Per-request selection is a feature of the latest client version, so upgrade if you rely on it.